`entryId` and `apiKey` are the two identifier fields of `ZoomCCItem`, the object passed to `service.init`, that appear in the Zoom plugin's Android Contact Center examples (anthropics/knowledge-work-plugins). Chat and video use `entryId`, written as `entryId = chatEntryId` and `entryId = videoEntryId`. The scheduled callback service differs and sets `apiKey` instead:

```kotlin
ZoomCCItem(
    apiKey = callbackApiKey,
    sdkType = ZoomCCIInterfaceType.SCHEDULED_CALLBACK,
    serverType = CCServerType.CCServerWWW
)
```